**Per-language names for the project and workspace settings**

`project` and `workspace_id` are the base names of two settings on the beta SDK client for Claude Models on Google Cloud (Anthropic managed). Several languages spell them differently:

| Language | Project | Workspace |
| --- | --- | --- |
| Python | `project` | `workspace_id` |
| TypeScript, PHP | `project` | `workspaceId` |
| Go | `Project` | `WorkspaceID` |
| Java | `.project()` | `.workspaceId()` |
| C# | `GoogleCloudClientOptions.Project` | `GoogleCloudClientOptions.WorkspaceId` |
| Rust | `.project()` | `.workspace_id()` |

A value supplied at client creation wins over the matching environment variable.